Context editing in the Claude API makes two kinds of edits, tool use clearing and thinking clearing, and applies them in real time. You request it on `/v1/messages` with `context_management`. The feature is eligible for zero data retention under Legacy ZDR and under EFS ZDR, the beta Enterprise Frontier Safeguards arrangement. HIPAA readiness does not cover context editing, so protected health information (PHI) should not be sent through it.